**Relaying tasks from Slack to Claude Code on the web**

Passing a task from a Slack message to Claude Code on the web is what Anthropic added to its Slack offering on December 8, 2025. The Claude app for Slack existed before that date, and Anthropic presented the relay as an expansion of that app. The added ability is the Claude Code and Slack integration, which was in beta as a research preview when announced.